For a developer building retrieval augmented generation (RAG) with the Claude API, Claude Academy has lessons on strategies for chunking text and on text embeddings. Further lessons describe the full RAG flow and then implement it. BM25 lexical search follows, and the final lesson presents a multi-index RAG pipeline. The module that gathers this material is "RAG and Agentic Search", part of the course "Building with the Claude API".